# Worked Example: Tracing One Weather Question Through Claude Tool Use

Tool use lets Claude answer with data that a developer's server fetches on its behalf. This trace follows a single weather question in an application built on Claude with Amazon Bedrock, and notes which piece of code is in play at each point. The Claude Academy course on Claude with Amazon Bedrock gives the execution order of those pieces as JSON schema, ToolUse part, tool function, ToolResult part.

**Server to Claude.** A user asks about the weather. The server forwards the question and adds details on how current weather data can be retrieved. The component here is the *JSON schema*, a specification that is included with the request.

**Claude to server.** Claude analyzes the question, sees that it needs current weather information, and asks the server for that specific data. This step is called the tool request, and the *ToolUse part* is the component that belongs to it.

**On the server.** The *tool function*, which the developer wrote, runs next. In this example the server calls a weather API and gets live readings.

**Server to Claude again.** The server passes the live data back. The *ToolResult part* comes last among the four components.

**Claude's answer.** In the step called the final response, Claude puts the original question together with the fresh weather data. The user receives a complete, informed answer that reflects current conditions.

Across the trace, Claude contributes twice: once to name the external data it needs, and once to write the answer from the data it was given.